**Q:** The KMS console opened in the region I normally work in, under my personal dev account. Can I just make the encryption key for our Claude workspace there?

**A:** Check both before you click anything. For customer-managed encryption keys (CMEK) on Claude Platform on AWS, the AWS KMS key has two placement rules. It belongs in the AWS account that hosts your Claude organization, and it belongs in the same region as the workspace it will protect. Sign in to the hosting account, where you need `kms:CreateKey` and `kms:PutKeyPolicy`, and switch the KMS console to the workspace's region. With the AWS CLI, pass that region to `aws kms create-key` through `--region`. These rules apply when your Claude Console sidebar shows **Account managed by AWS**.